**Keeping mismatched output out of the next thread**

After Claude returns output that fails your schema on a message thread, the Claude API beta feature for server-held conversations, the conversation should restart from your last message with the faulty reply gone. Users of the SDK thread helper have one extra check, since the helper can hold on to that reply: when the helper's params finish with the faulty `assistant` message, strip it out of `messages` first. The trimmed conversation then goes out as a new create request, meaning a request carrying `"thread": {"type": "create"}`, instead of a continuation of the old thread.